Download entries in `state_changes`, part of the `browser_state` block of the Claude API's browser use tool (`browser_toolset_20260801`), carry only the fields their `type` declares. A `download_started` entry, for instance, has no `path`. `size_bytes` is a non-negative integer and `download_id` is non-empty. Each of `download_id`, `url`, `path` and `error` is at most 4,096 characters and contains no control characters or Unicode line or paragraph separators.